Upload a version or delete the Skill: those are the two ways to deal with an Agent Skill that was emptied of versions while on the Claude API's `skills-2025-10-02` beta. Uploading brings it back into list responses, which omit it in the meantime once the beta header is gone. The upload also gives the Skill a current version, and the lack of one is why a 400 error comes back from `GET /v1/skills/{skill_id}`.